Novel or high-stakes matters are a poor place to pilot Claude unless strong human review is in place. Better candidates involve many documents in a standard shape: a law firm could try first-draft research memos or diligence document review, while an in-house team might start with drafting privacy impact assessments (PIAs) or triaging non-disclosure agreements (NDAs). Both the warning and these examples come from the foundation phase of Anthropic's Claude for legal adoption roadmap.